**Is file download only on Anthropic's own API?**

*We're choosing a cloud and I'd heard that downloading Claude files only works against api.anthropic.com.*

Download File (`/v1/files/{file_id}/content`) has documented curl examples for four platforms, each with its own base URL and authentication:

- **Claude API:** `api.anthropic.com`, with an API key as the bearer token.
- **Claude Platform on AWS:** `aws-external-anthropic.$AWS_REGION.api.aws`, with AWS SigV4 signing and an `anthropic-workspace-id` header.
- **Google Cloud (Anthropic managed):** `claude.googleapis.com`, with project and workspace in the URL and a gcloud access token as the bearer token.
- **Microsoft Foundry:** `$ANTHROPIC_FOUNDRY_RESOURCE.services.ai.azure.com/anthropic`, with an `api-key` header.

All four send `anthropic-version: 2026-10-21`. Whichever you choose, only tool-generated files, such as code execution output, can be downloaded.